**Reporting a malfunctioning Anthropic crawler**

Suppose an owner has blocked ClaudeBot, Anthropic's training-content robot, in robots.txt and suspects that the bot is not behaving as it should. Anthropic needs some way to verify such a report, which is hard unless the sender's address contains the domain in question. The owner should therefore email Anthropic from an address on that domain. Questions about Claude-User, Claude-SearchBot or the bots in general go by the same route.